Orion Connect, Envestnet and Addepar could each supply a household's liquid book, so finding tools for two or more of them sets off a three-part sequence. Reads of the alternative-investment platforms establish the household, and an `IDENTITY MISMATCH` from any of them is cleared up first. One question then goes to the advisor: which system is the book of record for the liquid book and IPS target? The Step 2 liquid read is sent solely to the system named. Alts reads need no such question and all go out. The sequence is prescribed by alts-brief, a skill in Anthropic's Claude for Financial Advisors plugin.